**When a thread ends with something left to do**

A channel discussion sometimes leaves a specific follow-up task that Claude is able to handle for one of the participants. In that situation, with the channel on the default **Respond automatically** option, Claude Tag may volunteer within the thread. The person might see a single-line reply that is public to the thread, or a card that only they can view, which Claude Tag calls a private suggestion. Making the offer is optional for Claude.